**Review comments on a draft comparison of Claude Compliance API vendors**

The draft summarizes partner integrations built on the Claude Compliance API, which is available to Claude Enterprise plans and Claude Platform customers. Five lines need correction.

**Draft: "CrowdStrike protects Claude today through Falcon AIDR and Falcon Shield."** Those two are a future extension. The current integration brings Claude activity into the Falcon platform, with real-time visibility, detection, and automated response delivered by Falcon Next-Gen SIEM and CrowdStrike's Agentic SOAR.

**Draft: "Cyera is self-serve and works with any Claude product."** Cyera integrates with Claude Enterprise, and customers begin by contacting their Cyera sales rep, although deployment takes just minutes. Add what it does: it shows conversations, files, and user activity, analyzes every interaction through OmniDLP, and applies 95%-precision data classification plus risk scoring.

**Draft: "Bold Security only guards against careless employees."** Bold prevents misuse of sensitive data by users or by AI agents, and its real-time protection runs directly on the endpoint.

**Draft: "Cato only produces audit reports."** Cato Networks' Cato AI Security audits all Claude interactions, and it also secures and governs them by enforcing real-time policies, preventing data leakage, and keeping compliance visibility.

**Draft: "Concentric AI sees only activity from the install date onward."** Concentric AI Semantic DLP includes historical activity across Claude's browser and desktop apps when it captures prompts, responses, and attachments. Mention too that it reveals the AI tools employees use, shadow AI among them.